**Worked example: an agent's morning with the Omnicasa plugin for Claude**

Consider a real estate agent whose records are kept in Omnicasa, a real estate CRM. The agent adds the Omnicasa plugin from the Claude marketplace and signs in with an Omnicasa account. The plugin's connector, named Omnicasa, connects to mcp.omnicasa.com, and the plugin is described as covering the agent's agenda, properties, contacts, tasks and messages within Claude.

The first request of the day is "What's on today?" A question like this is what the plugin's daily-briefing skill is intended for, along with questions about tomorrow and requests for a morning overview. The briefing it describes has two components. The agenda comes grouped by property visit, and alongside it are the tasks that are due and those already overdue.

Suppose one of the day's visits is to a property whose ad exists only in Dutch. The agent asks for French and English versions. Translation is one of three jobs given to the listing-texts skill, the others being writing and rewriting, and Dutch, French and English are the languages it works in. The skill handles Omnicasa property ad texts and descriptions, and it bases them on the property's own data.

Saving is the last step, and it carries a condition: listing-texts saves the texts after approval. In this example the agent reads the French and English versions, approves them, and they are then saved.